**Q: Our analysts send Claude a question about the same report roughly every 20 minutes. Which setting makes the cached report outlast that gap?**

Set an explicit TTL (time-to-live) of 1 hour. A Claude API prompt cache entry has a default TTL of 5 minutes, which is shorter than your interval. Adding `"ttl": "1h"` inside the content block's `cache_control` object keeps the entry for 1 hour. In the Python SDK, with `report_text` holding the report:

```python
response = client.messages.create(
    model="claude-opus-5-6",
    max_tokens=16000,
    system=[{
        "type": "text",
        "text": report_text,
        "cache_control": {"type": "ephemeral", "ttl": "1h"}
    }],
    messages=[{"role": "user", "content": "What changed in the third quarter?"}]
)
```

The `type` stays `"ephemeral"`. The report text also has to stay identical, because any byte change in the prefix invalidates everything after it.